A training coordinator published an onboarding guide as a Claude artifact, and reviewers left notes on it. She asks the company's Claude administrator whether anyone has actually opened those notes, and on which draft.

The administrator can answer from the Compliance API. `GET /v1/compliance/activities` returns a `claude_artifact_comments_viewed` activity (`ClaudeArtifactCommentsViewed`) when an artifact's comments were viewed.

```
GET /v1/compliance/activities?activity_types[]=claude_artifact_comments_viewed
```

Each record includes an `actor` and `claude_artifact_id`, which the administrator matches against the guide. The optional `claude_artifact_version_id` names the version of the artifact whose comments were served, when that is known, so some records will not identify a draft. Writing, resolving or deleting comments is a separate activity type, `claude_artifact_commented`; this one is about viewing.